**Q: How do I run the open source license check in Anthropic's claude-for-legal IP plugin? What do I pass it?**

Type `/ip-legal:oss-review` followed by one of four inputs: a file path to a manifest or SBOM (software bill of materials), a package name, a repo path, or pasted text. The `oss-review` skill in the `ip-legal` plugin gives these examples:

```
/ip-legal:oss-review ~/code/my-project/package.json
/ip-legal:oss-review ~/code/my-project/requirements.txt
/ip-legal:oss-review redis
/ip-legal:oss-review ~/code/my-project  # repo root — scan all manifests
```

The first two point at a single manifest file, one `package.json` and one `requirements.txt`. The third names one package, `redis`. The last passes the root of a repository, and in that case all manifests in the repo are scanned.